# Troubleshooting: a Claude Code output style is not behaving as written

An output style gives Claude instructions on role, tone, and format for a Claude Code session. A custom style is a Markdown file with YAML frontmatter. These four symptoms have distinct causes.

**The style is listed under its file name, and none of its settings apply.**
If you did set `name`, the frontmatter probably failed to parse. Claude Code still loads a style with broken YAML, but it uses the file name and leaves every field unset. Run `claude --debug` to read the parse error. When only one setting is missing, check the spelling of that field, since Claude Code skips a misspelled field silently.

**`keep-coding-instructions: true` changes nothing.**
This field preserves the built-in software engineering instructions, a section found only in Claude Code's full system prompt. Some models receive a shorter prompt without that section, and there the field has nothing to keep. Setting `CLAUDE_CODE_SIMPLE_SYSTEM_PROMPT` to `0` gives any model the full prompt.

**A different style is active than the one in your `outputStyle` setting.**
Look at your enabled plugins. A style shipped in a plugin can declare `force-for-plugin: true`, which applies it automatically while the plugin is enabled and wins over your own `outputStyle` value. When several enabled plugins declare it, the one loaded first is used. The field defaults to `false` and applies only to plugin styles.

**A subagent ignores the style.**
This is expected. A subagent is a helper for a focused task, and it runs its own system prompt, so styles do not alter its responses. The exception is a fork, which inherits the parent's entire conversation and system prompt. Styles reach the main conversation and forks only.